Letting tool calls pause for approval in Claude Managed Agents takes two pieces of Ruby. One is configuration: the agent's `agent_toolset_20260401` entry in `tools` carries `default_config: {permission_policy: {type: "auto"}}`, which selects the `auto` policy. The other is a loop over the session's event stream that responds when a call is paused. The loop below is written for a run with nobody watching, so it sends `deny`; approving everything with `allow` is never the right shortcut.

```ruby
stream = client.beta.sessions.events.stream_events(session.id)
stream.each do |event|
  case event.type
  in :"agent.tool_use" | :"agent.mcp_tool_use"
    if event.evaluated_permission == :ask
      client.beta.sessions.events.send_(
        session.id,
        events: [{type: "user.tool_confirmation", tool_use_id: event.id, result: "deny"}]
      )
    end
  in :"session.status_idle"
    break unless event.stop_reason.type == :requires_action
  in :"session.status_terminated"
    break
  else
    # ignore other event types
  end
end
```